**Managed Agents request quotas: numbers, please. Per key or per org?**

Per organization. Claude Managed Agents (beta) counts requests per minute (RPM) in three endpoint groups:

| Endpoint group | RPM |
|---|---|
| Create operations on Agents, Sessions, Vaults | 300 |
| All other operations on Agents, Sessions, Vaults | 600 |
| All operations on Environments | 60 |

Creating an agent, a session or a vault counts against the 300 RPM limit, while retrieving, listing, updating or archiving one counts against the 600 RPM limit. Environments have no such split between creates and other calls: everything falls under 60 RPM, with at most 5 concurrent. Exceeding a limit returns `429` with `rate_limit_error` and a `retry-after` header in seconds.